**Q: I figured `claude plugin test` would hit the real model and my real stored data, so I've avoided testing those parts of my mod. Is that right?**

It isn't. In a Claude Code mod test, no model, store, or tool runs at all. Wherever your mod expects Claude Code to answer, the test supplies the answer itself with a stub, which is a hook that answers in Claude Code's place.

Your test function receives two arguments for this job. The first, `$`, fires events through your mod's hooks. The second, `on`, registers the stubs. Inside a test whose function is `async ($, on) => { ... }`, they work together like this:

```typescript
on('tool.call', () => ({ result: 'ok' }))
await $.tool.call({ tool: 'Bash', command: 'ls' })
```

Here the stub answers the tool call, so `ls` doesn't run.